An estimator is reviewing a report from the Claude for Manufacturing plugin, published in Anthropic's `claude-plugins-official` repository. The headline mentions a count of past orders, and he cannot find that count in the table of computed values above the text. He wonders whether this matters.

It does under the plugin's shared file `computed-figures.md`. That table is the figures block, which code produces with one row per figure before the prose that uses it. The rule is that the prose quotes the block: a number that appears in the narrative, a table or a headline appears in the block with the same value. "A number in the prose with no row in the block is a defect." The requirement targets summaries written from memory, and the estimator can test it by matching each number in the text to its row, without re-running anything.